**C# v13: what do I assign to `Type` when building a Managed Agents text block?**

*First week with the Claude SDK. An older snippet sets `Type = BetaManagedAgentsTextBlockType.Text`, which won't compile for me. What value goes there?*

None: remove the line. In C# SDK v13 (Claude API version `2026-10-21`), the constructor fills in a required `Type` that has one possible value. This beta class is left with a single required property, so it also gains a constructor taking that property. A class with no required properties remaining is built with an empty constructor call.

```csharp
new BetaManagedAgentsTextBlock { Text = "Hello Claude!" };
new BetaManagedAgentsTextBlock("Hello Claude!");
new BetaManagedAgentsAlwaysAllowPolicy();
```

The first two lines are alternative ways to build the text block.